Given a Python string, getting its Claude token count takes three steps: wrap the string in a user message, send it with the ID of the model that will run inference, and read one attribute from the result. A small helper in the Anthropic Python SDK does all three:

```python
from anthropic import Anthropic

client = Anthropic()

def count(text: str) -> int:
    resp = client.messages.count_tokens(
        model="claude-opus-5-6",
        messages=[{"role": "user", "content": text}],
    )
    return resp.input_tokens
```

The method doing the work is `client.messages.count_tokens`, and the attribute with the number is `resp.input_tokens`.